**My company is on a Claude Team plan. I figured I could switch on computer use in Claude Desktop by myself, like my friend on Pro did. What am I missing?**

Team and Enterprise plans, where computer use in the Code tab is in public beta, add two requirements. Your Claude Desktop app must be v18.33141.0 or later. An Owner of your organization also has to turn on computer use in **Organization settings > Capabilities**, at https://claude.ai/admin-settings/capabilities. Check your app version first, then ask an Owner to enable the setting. Be aware that some organizations can't turn on computer use at all, so the Owner may not be able to enable it. Computer use is the feature that lets Claude open your apps and control your screen.